**Q: My sandboxed scripts in Claude Code need `~/.aws` and `~/.ssh`. How do I switch off the default hiding, and is there a catch?**

Set the credentials preset to `"none"` in your user settings file, `~/.claude/settings.json` (Claude Code v2.1.341 or later):

```json
{
  "sandbox": {
    "credentials": {
      "preset": "none"
    }
  }
}
```

The catch is breadth: the common credential locations all become readable to sandboxed commands, and that includes the token files Claude Code itself uses for sign-in.

Your user-level value may also be ignored. If the `filesystem.allowManagedReadPathsOnly` setting is on, Claude Code accepts `"none"` from managed settings alone. To open a single location while keeping the default `"standard"` preset, a `filesystem.allowRead` entry can do that.